Focus view is a VS Code feature added in Claude Code 2.1.221. It is a toggle in the chat menu that hides tool activity behind an expandable summary for each turn, with a live indicator of the running tool. It can be toggled with `Ctrl+Alt+F` or with the "Claude Code: Toggle Focus view" command.